**Q: Filtering TRES `subTransaction` on a single wallet. I still have to pass an array, right?**

Right. In the TRES Finance GraphQL `subTransaction` query, the wallet filter is `belongsTo_In: [ID]`, and it takes an array even for one id. The tres-rollup-rules skill in the TRES Finance plugin for Claude Code lists it among filter names to be used exactly as written. Three related filters sit beside it:

- `asset_In: [ID]` takes an array of asset keys, for example `["ethereum_native"]`.
- `asset_AssetClass_In: [ID]` filters by asset class.
- `balanceFactor: Float` sets the direction, where `-1` means OUTFLOW and `1` means INFLOW.

Combining the wallet, asset and direction filters is how the skill isolates one group of sub-transactions for a closer look.